When a secrets manager issues a new key for a service that Claude calls from Slack, that system can deliver the key to Claude Tag itself. The same goes for a pipeline that needs to register a new credential, look up existing ones or remove one. The credentials live in a Bundle, and the interface that adds, reads, updates and deletes them is the Claude Tag API. It is restricted to Claude Enterprise organizations and is still a beta, identified by the beta header `experimental-claude-tag-2026-10-21`.